"Review round 14" appears on the screen of a pub-quiz generator whose agent's question set has been checked only once. The developer's counter goes up on every review-related event that comes through the stream.

The inflated number comes from `span.outcome_evaluation_ongoing`. In Claude Managed Agents (beta), an outcome is a goal defined for the agent to work toward, and its evaluation is reported with span events. `span.outcome_evaluation_start` announces that evaluation has begun. While that evaluation is still in progress, the ongoing event serves as a heartbeat; it does not mark a new round.

The quiz app can use the heartbeat to keep a "still reviewing" label alive. Completed rounds are counted from `span.outcome_evaluation_end`, the event that says an evaluation cycle has completed.